**Q: I want something tiny to put behind an MCP tunnel just to prove Claude can reach it. Is there a minimal Python server I can copy?**

The quickstart for MCP tunnels on Claude Platform (research preview) uses this one, saved as `hello_server.py` and relying on the Python `mcp` package:

```python
from mcp.server import MCPServer

mcp = MCPServer("hello-server")


@mcp.tool()
def hello(name: str = "world") -> str:
    """Say hello to someone."""
    return f"Hello, {name}!"


if __name__ == "__main__":
    mcp.run(transport="streamable-http", host="0.0.0.0", port=9000, stateless_http=True)
```

`MCPServer` comes from `mcp.server`, and the instance is named `hello-server`. The `@mcp.tool()` decorator turns `hello` into the server's single tool. The `mcp.run` call selects the `streamable-http` transport, binds to `0.0.0.0` on port 9000, and sets `stateless_http=True`.